Beyond its core endpoints, a user-management API in one example prompt is expected to answer health checks at `GET /api/health` and to support versioned paths of the form `/api/v1/...`. User listing endpoints are to be paginated, and admin user management gets basic search. Configuration varies by environment (development, staging and production), and middleware logs requests and responses. These six items are the additional features requested in the sample Claude Code REST API prompt in Anthropic's guide "Scaling agentic coding across your organization".